# Runbook review: corrections to a Claude Tag admin checklist

A teammate drafted four lines for a Claude Tag (Claude in Slack) support checklist. Each needs a change.

> 1. If Claude can't fetch a page, enable web search in claude.ai admin settings.

That setting doesn't open network access for channels. Web search is separate and works regardless, so Claude may answer from search while being unable to fetch the same page.

> 2. For broad network access, switch on Full access on the channel's General tab.

The location is wrong. Pin an organization-scoped environment whose network access level is Full access in the **Environment** setting on the **Advanced** tab of the channel's, workspace's, or **Slack** page, then test in a new thread.

> 3. For "Claude is disabled in this channel", always turn on the channel's own switch.

Some **Slack** pages have a single **Respond in channels** switch instead of per-channel switches. In that layout, the message means the single switch is off or the channel's workspace is switched off on its own. Select the **Slack** row on the **Channels** tab at `claude.ai/admin-settings/claude-tag` and check that **Respond in channels** is on.

> 4. If permission checks block routines because Claude Sonnet 5 is off, move the routines to Claude Sonnet 5 and delete the allow rules.

Neither step is needed. When an Enterprise plan admin has turned that model off for the organization, an Owner or Admin turns Claude Sonnet 5 back on under **Model access** at `claude.ai/admin-settings/models`, plus Claude Opus 5 if members use personal connectors in channels. Sessions and routines keep their chosen models, auto mode allow rules can stay, and a routine picks up the change on its next run.